**Can I have Claude write a hook for me instead of looking up the details?**

*I'm new to Claude Code hooks and never remember which events exist or what exit code means what.*

You can, through the `/update-config` command, and Claude Code 2.1.359 (January 5, 2027) improved the hooks that Claude writes for you. In that release, `/update-config` began listing three things: every hook event, the input fields for each event, and what each exit code does. Those are the details you mention forgetting. If your installation is older than 2.1.359, it lacks this improvement; `claude --version` shows which version you have.